Two jobs at a language-school booking service share one Claude federation rule that is enabled for several workspaces. One job uses the Anthropic SDK and picks up `ANTHROPIC_WORKSPACE_ID`. The other uses the `ant` CLI, and neither that variable nor `--workspace-id` seems to have any effect on its login.

The two clients differ here. In Workload Identity Federation, a workspace ID is required when the rule is enabled for all workspaces or for more than one. Unlike the SDK, the `ant` CLI passes `ANTHROPIC_WORKSPACE_ID` into the token exchange only through a federation profile. The `--workspace-id` flag never reaches the exchange at all.

The fix for the CLI job has two parts. Give the CLI a federation profile that sets `workspace_id`, and set `ANTHROPIC_PROFILE` to the name of that profile. The profile also caches the access token between commands.